`references/output.md`, a file in Anthropic's `k12-check-for-understanding` skill, still sets the content when the skill renders its formative math check as Claude slides. It governs the items with their exact wording and order, what a figure's description may say, the sections of the teacher guide, and the rule of no provenance. Its file names, styles and HTML templates do not carry over to slides. Those apply only to the file path, where the check and guide are written as `.html` files.